Signature checking for Managed Agents webhooks does not need to be written by hand in PHP. One Claude SDK call compares the request's signature with `ANTHROPIC_WEBHOOK_SIGNING_KEY` and hands back a typed event. When it cannot do that, it throws `Anthropic\Core\Exceptions\WebhookException`, which the handler can catch. That call is the beta method `$client->beta->webhooks->unwrap()`, given the body and the headers.

```php
use Anthropic\Core\Exceptions\WebhookException;

try {
    $event = $client->beta->webhooks->unwrap(file_get_contents('php://input'), getallheaders());
} catch (WebhookException $e) {
    http_response_code(400);
    exit;
}
```